**Q: Where do I turn on auto-delete for inactive Claude Tag sessions?**

On the Enterprise plan, go to **Organization settings > Data and privacy** (https://claude.ai/admin-settings/data-privacy-controls). In the **Data retention** section, find the **Retention period for Claude Tag sessions** row and make one of these changes:

- To start, select **Days** in the row's unit menu and enter the number of days, from 30 to 36,500.
- To change the period, enter the new number of days.
- To stop, select **Off** in the unit menu.

Then click **Apply changes**, followed by **Confirm changes**. You need to be an Owner or have a custom role with **Privacy** set to **Can manage**. Sessions already inactive for longer than the period are included, and deleted ones can't be recovered.